To learn whether Zoom AI Companion is switched on inside a meeting embedded in an iOS app, the Swift example in the Zoom plugin's AI Companion Integration guide (anthropics/knowledge-work-plugins) calls `isAICompanionEnabled()`. That method lives on the Meeting SDK's AI Companion controller. The code reaches the controller in three steps, starting from `MobileRTC.shared()`, moving to `getMeetingService()`, and finishing with `getInMeetingAICompanionController()`.

```swift
let aiController = MobileRTC.shared().getMeetingService()?.getInMeetingAICompanionController()

if let isEnabled = aiController?.isAICompanionEnabled() {
    print("AI Companion enabled: \(isEnabled)")
}
```